**User typed a message while tools were pending**

*In our chat app, Claude called two custom tools and `wait`. The user then typed something, so I sent their text first and the results after it. Now I get `` `tool_use` ids were found without `tool_result` blocks immediately after ``.*

Order is one problem, and a missing answer may be another. The Claude Messages API requires the message right after a Claude response to answer every call in that response, ahead of any other content. Move the `tool_result` blocks to the front and put the user's text after them.

Then count the results. The wait tool, named `wait` and used with async tools, needs an answer like any other call. The call that the error refers to can be the wait call in the last response.